**Decision guide: choosing a pattern, an example and parameter types**

The action-creator skill in the email-agent demo (Anthropic's claude-agent-sdk-demos repository) helps Claude turn a user's workflow into an action template, a TypeScript file behind a one-click chat button. Three choices shape the file.

**Which pattern?** The skill describes four. If a message goes to one known address, use sending an email to a specific recipient. If the same step applies to many emails, use a bulk email operation. If an email must be analyzed before acting, use AI-powered email processing. If an email is passed along with analysis attached, use email forwarding with enhancement.

**Which example file?** For invoice reminders to a specific vendor, read `templates/send-payment-reminder.ts`. For bugs forwarded to engineering with AI analysis, read `templates/forward-bug-report.ts`. For archiving newsletters from specific sources, read `templates/archive-old-newsletters.ts`.

**Which parameter shape?** Inputs are declared with JSON Schema in `parameterSchema`, which has `type: "object"` and a `properties` map. Give each parameter a `description` and a `type` of string, number or boolean. Add an `enum` list when the choices are fixed; it acts as a dropdown. Add a `default` when a fallback value fits, as the skill's `daysOld` example does with `default: 30`. List mandatory parameters in the `required` array.

A payment reminder shows the choices together. It takes the specific-recipient pattern, which builds the body from a template string filled with the action's parameters, sends it, and returns the result:

```typescript
const body = `Hi ${recipientName},
Your invoice ${invoiceNumber} for ${amount} is ${daysPastDue} days past due...`;

await context.sendEmail({
  to: "accounts.payable@acmecorp.com",
  subject: `Payment Reminder: Invoice ${invoiceNumber}`,
  body
});
```